# Preflight checklist for a router that sends web search to many Claude models

Some services pick a Claude model per request and attach the same web search tool to each Messages API call. Three checks keep such a router from sending a combination that the model cannot use.

**1. Confirm that the model accepts web search.** The Models API reports this for each model in `capabilities.server_tools.web_search.supported`, and the value can be read before any request is sent. The supported models are:

- Claude Fable 5.2, 5.1 and 5
- Claude Mythos 5.2, 5.1, 5 and Mythos Preview
- Claude Opus 5.6, 5.5, 5, 4.8, 4.7, 4.6 and `claude-opus-4-5-20251101`
- Claude Sonnet 5.6, 5.5, 5 and 4.6
- Claude Haiku 5.5 and `claude-haiku-4-5-20251001`

**2. Confirm that the model qualifies for dynamic filtering.** Support for web search does not imply support for this feature. With basic search, every result is loaded into the context window whether or not it is relevant. With dynamic filtering, on `web_search_20260209` and later versions, Claude writes and runs code that filters the results first, which lowers token use on search-heavy requests. The feature is available with Claude 4.6 and later models and with Claude Mythos Preview.

**3. Set the caller for models without programmatic tool calling.** Programmatic tool calling here means that web search is called from code execution. A model that does not support it requires a direct call:

```json
{
  "type": "web_search_20260209",
  "name": "web_search",
  "allowed_callers": ["direct"]
}
```

If the setting is missing for such a model, the API returns a 400 error that says to set it. Setting `allowed_callers` to `["direct"]` also means that the search runs without dynamic filtering, so the router should not expect filtered results on those calls.